Some sub-analyses still need the lead model's full capability even after routine reading has moved to a cheaper agent. For that reason, a Claude Managed Agents (beta) coordinator does not give up self-delegation when it gains a low-cost worker. The worker exists as a separately created agent, and the roster of delegation targets names both it and the coordinator's own copies. In the Python SDK, where `worker` is the object returned when the cheaper agent was created, the roster reads:

```python
"predefined_agents": [worker.id, {"type": "self"}]
```